An escape-room chain keeps a spreadsheet of token consumption for its hint-writing agent. After adding a step that reorganizes the agent's notes, the developer sees a row of zeros and a model column that holds an object where plain text was expected.

Both come from the shape of a newly created `dream` resource in Claude Managed Agents (Dreams is in research preview on the Claude API):

```json
{
  "model": { "id": "claude-opus-5-6" },
  "usage": {
    "input_tokens": 0,
    "output_tokens": 0,
    "cache_read_input_tokens": 0,
    "cache_creation_input_tokens": 0
  }
}
```

All four `usage` counters start at 0 in the create response, and they update once the dream is `running`, so the spreadsheet should take them from a later retrieval. The model is sent as a string such as `claude-opus-5-6` but returned as an object, so the name is read from its `id` field.